Mateo is writing the part of his finance chatbot that must notice when Claude wants one of his functions run. His app calls `claude-opus-5-5` through the Claude API, and he was about to search the reply text for function names.

That search is unnecessary. When a request defines client tools (tools that his own code runs) in the `tools` parameter, the response may contain `tool_use` content blocks. With a `get_stock_price` tool defined and the question "What's the S&P 500 at today?", a block might look like this:

```json
{
  "type": "tool_use",
  "id": "toolu_01D7FLrfh4GYq7yT1ULFeyMV",
  "name": "get_stock_price",
  "input": { "ticker": "^GSPC" }
}
```

Mateo's code checks for `type` equal to `"tool_use"`, reads `name` to pick the function, and passes it `input`. It also keeps `id`, which is needed to return the result. Such a block may appear but is not guaranteed. Server tools behave differently, each in its own way.